**One of our API keys leaked. I removed it from the Claude Tag Bundle, so we're safe now?**

Only partly. Deleting a credential from a Claude Tag Bundle, the container that holds secrets Claude uses for outside services from Slack, ends the access it gave Claude within about a minute. It does nothing to the key at the service that issued it. The secret still works there, so anyone holding the leaked value can keep using it. Go to that outside service and revoke the key as well. A delete through the Claude Tag API (beta, Claude Enterprise only) stops Claude's use of the secret, while revocation at the service stops everyone's.